An on-call administrator, Yusuf, gets the same "agent failed" alert for every problem. He cannot tell a busy model from a broken connection to a tool server.

Managed Agents sessions on Amazon Bedrock (beta) report problems during session execution as `session.error` events. The `error` field is one of 14 variants, so alerts can be routed by cause. The variants include:

- Model overloaded, emitted after automatic retries are exhausted.
- Model rate-limited.
- Model request failed, for a reason other than overload or rate-limiting.
- MCP connection failed, when connecting to an MCP (Model Context Protocol) server fails.
- MCP authentication failed.
- Tool use limit reached.

Yusuf retrieves them with the List Events endpoint:

```
GET /anthropic/v1/sessions/{session_id}/events?types[]=session.error
```